A front-end developer is building an internal status board and needs a label for every kind of Datadog alert and a colour for every condition one can be in. The datadog-api skill's reference, in Anthropic's claude-tag-plugins repository, lists both sets of values for Datadog monitors.

A monitor's `type` has thirteen listed values: `metric alert`, `query alert`, `service check`, `log alert`, `trace-analytics alert`, `slo alert`, `event-v2 alert`, `composite`, `process alert`, `rum alert`, `ci-pipelines alert`, `audit alert` and `database-monitoring alert`. The `type` field appears in the body sent to `POST /api/v1/monitor` when a monitor is created.

A monitor's `overall_state` has seven values: `OK`, `Alert`, `Warn`, `No Data`, `Skipped`, `Unknown` and `Ignored`. Her board needs seven colours, and the strings differ in case: the types are lowercase and the states are capitalized.